Samir built a terminal chat helper for his coding students. A student asks it to create `hello.py`, then asks "What's in that file?" and the helper has lost the thread. His workaround is pasting earlier messages into each new prompt.

The Python Agent SDK's `query()` function starts a new conversation on each call by default. For a continuous conversation, Samir should keep one `ClaudeSDKClient` connected across turns so Claude remembers earlier messages. He creates the client, connects once, sends each message with `client.query()`, and disconnects at the end.

```python
import asyncio
from claude_agent_sdk import ClaudeSDKClient, ClaudeAgentOptions


async def main():
    options = ClaudeAgentOptions(
        allowed_tools=["Read", "Write", "Bash"], permission_mode="acceptEdits"
    )
    client = ClaudeSDKClient(options)
    await client.connect()
    while True:
        user_input = input("You: ")
        if user_input.lower() == "exit":
            break
        await client.query(user_input)
        async for message in client.receive_response():
            print(message)
    await client.disconnect()


asyncio.run(main())
```